A proposal asking for a 25% deposit from a business that normally requires 50% carries weaker terms than usual, and the owner should hear about it before the customer sees the document. Pointing out such shortfalls against the owner's normal terms, ahead of sending, is an instruction that the proposal-builder skill in Anthropic's small-business plugin gives to Claude.